**Q: An old teammate note mentions the Remote Control error `no OAuth token available for recovery (code <N>)`, but my Claude Code never prints that. Was it removed?**

It was reworded. Before Claude Code v2.1.224, two Remote Control disconnect messages had different text:

* `JWT refresh failed: no OAuth token — run /login` read `no OAuth token available for recovery (code <N>)`
* `OAuth token refresh failed — run /login to re-authenticate` read `OAuth token refresh failed — re-authenticate, then re-enable Remote Control`

Your teammate's note therefore matches a version earlier than v2.1.224. Three more messages arrived in v2.1.225: `Claude.ai login expired`, `Claude.ai login was rejected`, and `OAuth token unavailable`.